Ordinarily a company offering zero data retention (ZDR) on Claude checks for itself which of its customers are eligible. On Amazon Bedrock, that check is sometimes replaced: the company gives every customer an enrollment link and then looks for Anthropic's approval, without which the customer isn't eligible. The replacement applies when Anthropic has told the company that its end customers apply to Anthropic directly. Companies told this follow a distinct process, called letting end customers apply for zero data retention.